**`SDKControlReadFileResponse` (TypeScript Agent SDK)**

`SDKControlReadFileResponse` is the return type of `readFile()` in the TypeScript Agent SDK.

```typescript
type SDKControlReadFileResponse = {
  contents: string;
  absPath: string;
  truncated?: boolean;
  encoding?: 'base64';
  lossy?: boolean;
};
```

`contents` holds the file's text. If you requested `encoding: 'base64'`, it holds base64 data instead, and the response's `encoding` field is set to `'base64'`. `absPath` gives the resolved absolute path. `truncated` is set when the file was longer than the `maxBytes` cap, in which case the contents were cut at that limit.